**Code review question: our Python agent never calls `close()` on its browser and desktop toolsets, but the TypeScript one does. Did someone forget?**

Probably not, if the Python code opens them in a `with` block. Anthropic's example for running the beta browser and computer toolsets together cleans up differently in each SDK. Python puts both instances, built from your own driver classes, in one `with (...)` statement:

```python
with (
    MyBrowser(backend, url_policy=url_policy) as browser,
    MyDesktop(display, confirm=confirm) as desktop,
):
    ...  # run the tool runner here
```

TypeScript constructs them first, then closes both explicitly in `finally`:

```typescript
const browser = new MyBrowser(backend, { urlPolicy });
const desktop = new MyDesktop(display, { confirm });
try {
  // run the tool runner here
} finally {
  await Promise.all([browser.close(), desktop.close()]);
}
```

Check that the Python tool runner loop sits inside the `with` block.